The new release's archive holds two resources for rolling back self-hosted Claude Managed Agents. Its changelog lists the extra work needed to go back from each release. Its documentation gives the rollback steps for each setting that you added after the upgrade. Some of those settings have to be undone while the new release is still running, with TLS for the egress gateway as one example. Keep a record of everything that you undo.